**Does Merchkit's Claude plugin have anything for grid views?**

It has five grid view tools, as named in Merchkit's listing in the Claude marketplace: `create_grid_view`, `get_grid_view`, `list_grid_views`, `reorder_grid_views` and `set_grid_view_column_visibility`. Going by the names, they cover creating a grid view, getting one, listing them, reordering them and setting column visibility. Merchkit is an AI-Native product catalog, and it says that every tool in its plugin is workspace-scoped and runs the same validation as the Merchkit API, a statement that includes these five grid view tools.